**I put the smart model at the top of the request. Backwards?**

*My reasoning was that the strongest model is in charge, so it goes in the main `model` field and the helper goes in the advisor tool.*

Yes, that is reversed. In a Claude API request that uses the advisor tool (beta), the top-level `model` is the executor, the faster and lower-cost model that generates most of the tokens. The `model` field inside the tool definition is the advisor, the higher-intelligence model consulted for planning. This excerpt makes Claude Haiku 5.5 the executor and Claude Opus 5.5 the advisor:

```json
{
  "model": "claude-haiku-5-5",
  "tools": [
    {"type": "advisor_20260301", "name": "advisor", "model": "claude-opus-5-5"}
  ]
}
```

Swapping those two IDs returns `400 invalid_request_error`, because the advisor must be at least as capable as the executor.